my-company-context.md is a reference file in the Common Room plugin, which sits in the partner-built folder of Anthropic's knowledge-work-plugins GitHub repository. It covers how to gather context about the user's own company: what the company sells, its ideal customer profile (ICP), and its competitive positioning. According to the file, some skills produce better output when they have this context, since account research, call prep and outreach can then be tailored to the user's specific product and value proposition.